A furniture-assembly helper stores each model's weight limit in a descriptive note attached to the instruction text. Claude sees the note, yet no source link ever points to the weight limit.

Citations in the Claude API draw only on text inside a document block's `source`. The optional `title` and `context` fields are passed to the model but can't be cited. Anything that needs a citation, like the weight limit, belongs in `source`. Background metadata belongs in `context`, as text or stringified JSON, because `title` is limited in length. A block for the Python SDK:

```python
{
    "type": "document",
    "source": {
        "type": "text",
        "media_type": "text/plain",
        "data": "Attach the legs first. Each shelf holds up to 20 kg.",
    },
    "title": "Bookcase instructions",
    "context": '{"product_line": "oak", "revision": 3}',
    "citations": {"enabled": True},
}
```

Here the 20 kg sentence is citable, while the revision number is not.